"I asked for the whole afternoon minute by minute and the chart stops after an hour," reports a developer at a furniture-assembly help app that runs on Claude.

A default limit explains it. The usage endpoint of the legacy Usage and Cost API, `/v1/organizations/usage_report/messages`, groups usage into time buckets (fixed intervals), and one-minute buckets default to 60. Hourly (`1h`) reports default to 24 buckets and daily (`1d`) reports to 7. Each default sits below its maximum: 1,440 for `1m`, 168 for `1h`, and 31 for `1d`. When a response has `has_more` set to `true`, the developer sends its `next_page` value as `page` in the following request and repeats until `has_more` is `false`. The legacy API serves Claude Console organizations, while the beta Usage and Cost Analytics API is the choice for new integrations.